**Q: I was editing a Claude Code settings file in the middle of a session and made a typo. Did I just lose all my settings until I fix it?**

You did not lose all of them. Claude Code 2.1.359 (January 5, 2027) changed what happens to a settings file that gets a mistake during a session: its last good version stays in force until the file is fixed.

There is one exception to know about. The last good version keeps its hooks, but it does not keep its allow rules. While the mistake is in the file, your hooks continue to apply and that file's allow rules do not. Correct the typo to end that state and have the file read as written.